**`DISPLAY_SIZE` versus `SCREENSHOT_SIZE`**

`DISPLAY_SIZE` and `SCREENSHOT_SIZE` are two constants you can define in a driver for the beta computer toolset (Anthropic Python and TypeScript SDKs). One records the real display, the other the size of every full screenshot sent to Claude.

```python
SCREENSHOT_SIZE = (1280, 720)
DISPLAY_SIZE = (2560, 1440)
```

When they differ, the driver converts both ways: Claude's points become display pixels, and the reported cursor position becomes screenshot pixels. With these values, `[640, 360]` from Claude corresponds to `(1280, 720)` on the display. Hold the screenshot size fixed for the entire session, and match the display's aspect ratio.